Code completion in an editor may offer a class or method from the Claude API's C# client, and code that uses it may compile without complaint. Neither shows that the member is stable. The better test is whether it is documented and meant for use outside the library. If it is not, a minor upgrade of the `Anthropic` package can alter it incompatibly and break the calling code. Members of this kind are the technically public library internals of the Anthropic C# SDK.